**We're about to ship a new version of a reviewer agent that five other agents hand work to. Will they pick it up on their own?**

No, each of the five needs its own update. In Claude Managed Agents (beta), an agent names the agents it can delegate to in the `predefined_agents` list under `subagents` or `workflows` in its `multiagent` block. Updating the reviewer creates a new version of the reviewer only. The agents that list it are not changed, and each keeps referencing the version it referenced before.

To move delegation to the new version, update each listing agent so that its list references that version. A `predefined_agents` list that you send replaces the stored one, so include the other entries too.